**Fewer results than calls after a mid-batch failure**

Count mismatches are rejected: if Claude asked for several browser actions and your reply covers only those up to the failure, the next request to the Claude API ends in `invalid_request_error`. The browser use tool (`browser_toolset_20260801`) expects an answer even for actions that never ran. Send one such block per skipped call, using that call's own ID:

```json
{
  "type": "tool_result",
  "tool_use_id": "toolu_...",
  "toolset_name": "browser",
  "is_error": true,
  "content": "Not executed: an earlier action in this turn failed."
}
```